**Q: 40,000 product descriptions to classify with Claude. No rush on results. Cheapest way?**

Use batch processing on Claude Platform. It takes many Messages API requests together in one batch and charges half the standard price for them. The processing is asynchronous, so you submit the batch and the work completes without your code holding out for an immediate reply to each request. A classification backlog with no one waiting on the answers suits that model well. Put the descriptions into Messages API requests and submit them through batch processing. The same requests sent individually would be billed at the standard price, twice the batch rate.